A freelancer named Tomas wrote a travel-planning agent that shows Claude's multiple-choice questions in a terminal. His first draft of the handler sent back only the traveler's picks, on the assumption that Claude already knew what it had asked.

The Claude Agent SDK for TypeScript expects more than the picks. When the `canUseTool` callback handles `AskUserQuestion`, Claude's tool for clarifying questions, it returns a `PermissionResult` with `behavior` set to `"allow"` and an `updatedInput` that holds two things: the original `questions` array and the `answers` object.

```typescript
return {
  behavior: "allow",
  updatedInput: { questions: input.questions, answers }
};
```

Passing `input.questions` through is required for tool processing, so Tomas has to add it back. The `answers` object maps each question's text to the label the traveler selected, or to the words the traveler typed in place of a listed option.